**Q: Total beginner here. When people "run" fine-tuning on Claude with a set of legal documents, what is happening under the hood?**

The model is retrained on the dataset you curated, and that retraining adjusts its weights and parameters, the internal values that shape its output. For legal summarization, the dataset holds original documents with corrected summaries, drawn from cases where earlier summaries fell short. The purpose of the retraining is to help Claude adapt to the specific requirements of your legal domain and get better at summarizing documents according to your standards. If you want to try it, be aware that Amazon Bedrock is currently the only place where fine-tuning Claude is available.